**`aud_tenant`, `scope` and `nickname`: who sets them and when they're missing**

`aud_tenant`, `scope` and `nickname` come from the customer, the organization running the agents, in a Claude Managed Agents workload authorization grant (a short-lived JWT; beta, available by request). `aud_tenant` is your identifier for the customer's account, such as `acme-prod`, present if the credential includes one. `scope` is the scope configured on the customer's credential, if any. `nickname` is the agent's name, cut to 64 characters, and it might be absent. Don't use `nickname` for authorization.